Comps, DCF, LBO and 3-statement modeling, deck QC and Excel audit are the shared skills of Claude for Financial Services, and they come packaged with every data connector in a single plugin. Anthropic's anthropics/financial-services repository tells users to begin with that plugin and then add other verticals, such as investment-banking or equity-research, according to the workflows they run. The plugin in question, marked as the core one, is financial-analysis.